**`iam/aws-secrets-manager-policy.json`**

`aws-secrets-manager-policy.json`, found in the `iam/` directory of the self-hosted Claude Managed Agents archive, is the policy that gives the server access to AWS Secrets Manager. Replace its placeholders, then attach it to the identity that the server runs as. The server authenticates to AWS in the same way that it does for inference. The policy goes with a `secret_store` block such as this one in the settings file:

```yaml
secret_store:
  type: aws_secrets_manager
  region: us-east-1
  prefix: cma-server/prod/
```